**Code review: a new cost integration for Claude Enterprise**

*Change under review.* A new nightly job collects spend for a Claude Enterprise organization by calling `cost_report` and `user_cost_report` under `/v1/organizations/analytics/`, authenticated with an Analytics API key.

**Comment 1: choice of endpoints.** These two endpoints are legacy, as are `usage_report` and `user_usage_report` under the same path. They remain supported, so the job would run, but new integrations should target the Usage and Cost Analytics API. Please switch before merging. The engagement and adoption calls that our team makes to other Claude Enterprise Analytics API endpoints can stay, since those are not legacy.

**Comment 2: credentials after the switch.** No new key is needed. An Analytics API key is an Enterprise Admin API key holding the `read:analytics` scope, and it is accepted by the Usage and Cost Analytics API as well as the Claude Enterprise Analytics API.

**Comment 3: the planned member lookup.** The description mentions fetching the member list later with the same key. Members and invites are Admin API endpoints, and an Enterprise Admin API key needs scopes other than `read:analytics` to reach them.

**Comment 4: what the current numbers would mean.** The cost and usage endpoints of the Claude Enterprise Analytics API report per-user and organization-level token usage and cost over time, and they are meant for usage-based Enterprise plans. Our plan is seat-based, so as written the job would return usage credits only. Engagement and adoption data has no such restriction and is offered on all Enterprise plans.